GitHub, GitLab, Azure DevOps, Bitbucket and Jira are the platforms named as supported by one plugin in the Claude plugin marketplace that brings Git and project management context to Claude. A user whose repositories or issue tracking live on any of those five can check the listing for that plugin, which is called GitKraken.